**Fixing "has a wildcard before the rest of the command" in Claude Code**

This Claude Code warning about a `Bash` allow rule has two fixes. The first is to replace the `*` that precedes the subcommand with the exact value you mean. The second is to move every `*` after the subcommand. Write a separate rule for each subcommand you want to allow.

```text
Before: Bash(git * main)          After: Bash(git checkout main)
Before: Bash(git -C * status *)   After: Bash(git status *)
```